**Support ticket: "My forced tool call comes back without the explanation I asked for"**

**Customer:** We build in Go on the Claude Messages API with Claude Opus 5. A colleague prototyped this in Python. The prompt asks Claude to explain first, yet no text comes before the call. I also can't find `tool_choice` under that spelling in Go.

```python
response = client.messages.create(
    model="claude-opus-5",
    max_tokens=1024,
    tools=tools,  # defines get_weather
    tool_choice={"type": "tool", "name": "get_weather"},
    messages=[{"role": "user", "content": "Explain your plan, then check the weather in Oslo."}],
)
```

**Engineer:** The prototype is working as designed. Passing that `tool_choice` together with a `tools` list that defines `get_weather` forces a call to `get_weather` on a model that accepts forced tool use, and `claude-opus-5` does. A forced response opens with the `tool_use` block. Claude Opus 5 writes no explanation ahead of it, even when the prompt requests one. It skips thinking too, so you won't find a `thinking` block.

**Customer:** Does losing the explanation make the call worse?

**Engineer:** Anthropic's testing suggests that it doesn't reduce performance.

**Customer:** Would the `any` type bring the text back?

**Engineer:** No, `any` also forces a call. What changes is who selects the tool: you name it under `tool`, and Claude picks it under `any`. Both types make Claude call a tool when it could have answered directly, both need a model that accepts forced tool use, and neither works with manual extended thinking. If the explanation matters, leave `tool_choice` at `auto`, ask for the tool in the `user` message, and check the response for a `tool_use` block, because Claude might answer without calling it.

**Customer:** And the Go name?

**Engineer:** Go and C# spell the parameter `ToolChoice`. Java and PHP spell it `toolChoice`.